Kenji maintains a legacy codebase with thousands of old warnings that he doesn't want Claude to read. He blocked `mcp__ide__getDiagnostics`, which worked in the terminal, yet Claude still cites editor warnings in the VS Code chat panel.

Claude Code reads VS Code's errors and warnings with a different tool in each place. The Claude Code CLI uses `mcp__ide__getDiagnostics`. The chat panel of the VS Code extension uses `mcp__claude-vscode__getDiagnostics`, which requires Claude Code v2.1.285 or later. A hook or permission rule has to name both tools to cover both.

Kenji puts deny rules for the pair in `~/.claude/settings.json`, a file that the extension shares with the CLI:

```json
{
  "permissions": {
    "deny": [
      "mcp__ide__getDiagnostics",
      "mcp__claude-vscode__getDiagnostics"
    ]
  }
}
```

This blocks the diagnostics tool in the CLI and in the chat panel.